Olu is a consultant who sets up Claude Code for a different client every month. With each new repository he faces the same question: given what he sees in the project, which ready-made package of expertise should he suggest?

The claude-automation-recommender skill in the claude-code-setup plugin has a skills reference that maps codebase signals, meaning traits of a project or its work, to skills from official plugins:

| Codebase signal | Skill | Plugin |
|---|---|---|
| Building plugins | skill-development | plugin-dev |
| Git commits | commit | commit-commands |
| React/Vue/Angular | frontend-design | frontend-design |
| Automation rules | writing-rules | hookify |
| Feature planning | feature-dev | feature-dev |

When Olu opens a client's Vue project, the mapping points to frontend-design from the plugin of the same name. For a client who is planning features, it points to feature-dev. The plugin column tells him what to add with `/plugin install`.